Tasks, identified as the `io.modelcontextprotocol/tasks` extension, is the Model Context Protocol's foundation for durable asynchronous execution. One success criterion of the MCP Tasks and Events Working Group concerns where Tasks ends up. The group counts it as met when Tasks is fully stabilized on the basis of implementation feedback and is promoted from an extension into the core MCP protocol. Both parts, stabilization and promotion, belong to the criterion.